**Hosted page (Claude Tag)**

A hosted page is one of the forms in which Claude Tag, Claude working in Slack, returns a result. It is a web page published on claude.ai, with its link posted in the Slack thread. The page remains available once the session has ended, and Claude updates it when someone asks for a change in that thread. Anyone who has access to the channel can open it. Claude uses this form for dashboards, prototypes, and reports.